**Q: How do I show different messages for different join failures when I'm using `ZoomMtg.join`?**

`ZoomMtg.join` belongs to Client View in the Zoom Meeting SDK for Web, and it takes `success` and `error` callbacks. The pattern shown by the Zoom plugin in Anthropic's knowledge-work-plugins repository switches on the numeric `err.errorCode` inside `error`, and falls back to `err.errorMessage` for other codes. Its examples are 3004 for a wrong password, 3712 for an invalid signature, and 4012 for a missing OBF token (App Privilege Token):

```javascript
ZoomMtg.join({
  // ... options
  success: (res) => {
    console.log('Joined successfully');
  },
  error: (err) => {
    switch (err.errorCode) {
      case 3004:
        alert('Incorrect meeting password');
        break;
      case 3712:
        console.error('Signature invalid - check SDK secret');
        break;
      case 4012:
        console.error('OBF token required for external meetings');
        break;
      default:
        console.error(`Error ${err.errorCode}: ${err.errorMessage}`);
    }
  }
});
```